If your own code downloads skills into a self-hosted Claude Managed Agents sandbox (beta), setting the executable permissions on the skill files is your job. The step matters because skills may ship executables for the agent to run directly. Each skill bundle carries a record of its executable permissions, and the manual step is unnecessary when the bundle is extracted by a component that preserves that record. The components that do so are the `ant` CLI worker and the SDK workers.